**Someone told me that turning on shell commands for Claude always rules out zero data retention. True?**

That is mistaken. The Claude bash tool is eligible for zero data retention (ZDR), and it is also HIPAA eligible. One caveat belongs with the ZDR status: restrictions apply to Covered Models, so check whether the model you call falls in that group before treating eligibility as unconditional.

For data handling, the bash tool is classed as a client-side tool run in your environment. Claude returns a `tool_use` block with the command, your application executes it, and the output goes back to Claude as a `tool_result`. This status applies to `/v1/messages` requests with the `bash` tool. Since command output is sent to Claude, redact credentials and other secrets before returning it.